Hannah, a freelance developer, is setting up a saved request in her HTTP client to read a thread's history from a recipe-planning agent on Claude Managed Agents. She has the URL and her key but is unsure which version and beta values to type into the header fields.

For the beta List Session Thread Events endpoint of the Claude API, Anthropic's examples send this pair together:

```
anthropic-version: 2026-10-21
anthropic-beta: managed-agents-2026-04-01
```

The `anthropic-beta` value names the Managed Agents beta, and `anthropic-version` carries the date `2026-10-21`. The same two values appear in the examples for `api.anthropic.com`, for Claude Platform on AWS and for Google Cloud (Anthropic managed), even though the URL and authentication differ across them. Both headers are listed as optional, but copying them makes Hannah's request match the examples.